Clearly established thresholds are a requirement of a proper evaluation for Claude ticket routing. An evaluation function can return whether each predicted intent was correct along with token usage, which are the values needed to measure accuracy and cost per classification. Those values do not define a good result. Thresholds and benchmarks do, and they allow a team to tell at scale, with impartial empiricism, which method is best and what changes might be needed to fit its requirements.